# Three requests, three approaches: a matching drill for Claude Managed Agents

Multiagent orchestration in Claude Managed Agents (beta) gives an agent three options. It can delegate tasks to **subagents**, write a **dynamic workflow** (a program that runs many agents in the background), or consult an **advisor** model. The first two pass work to other agents. The third supplies guidance while the work stays with the original agent. Pick an approach for each request before reading the answer.

**Request 1.** "Refactor this one payment module, and get a second opinion on the plan and the final diff."

*Advisor.* One agent should do the work, with outside judgment at two key moments. The primary thread consults the advisor mid-turn, and it is the only thread allowed to. Those consultations are billed at the advisor model's rates. Amazon Bedrock doesn't offer advisor models.

**Request 2.** "Have our database specialist agent investigate slow queries, then ask it more questions based on what it finds."

*Subagents.* Both signals are present: a listed specialist with its own system prompt and tools, and follow-up after a report. The delegating agent assigns the task, reads the report and settles the next step. Plan for a flat structure, since delegation has a depth of one level. If the investigation needs a second helper, the delegating agent assigns that task too.

**Request 3.** "Check all 300 configuration files against the new standard."

*Dynamic workflow.* Most work that needs more than one agent belongs here, and this job has many pieces that can run in parallel.

An agent whose `multiagent` block uses the `multiagent_20261001` type can combine all three approaches. That type isn't available on Amazon Bedrock, which accepts only `coordinator`.